**`frameDomains` is a declaration, not a ceiling**

The `frameDomains` declaration on an MCP App's `ui://` resource names the origins that a view embeds in Claude, but it shouldn't be treated as a limit on what the view can embed. The list that Claude reports through `app.getHostCapabilities()?.sandbox?.csp?.frameDomains` can contain origins that the connector's directory listing allows and that the server never declared for that view. Declare every embedded origin anyway, because Claude can restrict a view to the origins declared for it.